A sprint ticket for a construction-site safety assistant reads only "make sure old turns never change before Claude Sonnet 5.6." The assignee needs concrete tasks. The goal is append-only conversations, because Claude Sonnet 5.6 by default returns a 400 error when anything before a returned thinking block differs. Four steps get there:

1. Check the code for edits to the system prompt, tools or earlier messages. If a product such as the Claude Agent SDK manages the history, there might be nothing to change.
2. Replace each edit. Instructions or tools, for example, can be changed without an edit.
3. Pin an MCP server's tool list if that list can change.
4. Test on Claude Sonnet 5.6 outside a batch, because a failing batch item returns no error by default and the API can drop its failing blocks.